**Recognizing an RBAC Group in Claude API output**

An identifier such as `rbac_group_012rppKaSVsmTo6NqRDXQXNF`, with its `rbac_group_` prefix, is the ID of the RBAC Group in the sample reply from `GET /v1/organizations/rbac_groups/{rbac_group_id}`. It appears in the object's `id` field. The same sample labels the object with the string `"rbac_group"`, which sits in the `type` field. The Claude API endpoint that produces this object is Get RBAC Group, part of the RBAC Groups API that is restricted to Claude Enterprise organizations.